Writing a description for every color/size combination of a product is one of five content jobs that Anthropic suggests retailers pilot with AI. The other four are e-commerce catalog descriptions, category landing pages tuned for search engine optimization (SEO), email campaigns with subject line variations, and social media posts. People review the material before publishing. In Anthropic's Enterprise AI Transformation Guide for Retail, this project is called AI-powered content generation and marketing optimization.